# Decision Guide: Planned or Fallback Cloud Recording for a Zoom Meeting SDK Bot

Cloud recording appears in two roles in the Meeting SDK Bot (Linux) guide, part of the partner-built Zoom plugin in anthropics/knowledge-work-plugins. The requirement determines which role applies.

## Is Zoom-managed cloud recording the requirement itself?

If so, plan for it when the meeting is created. The guide limits the Meeting SDK to the job of joining and hands the recording workflow to the API and webhook skills.

- **Turning it on.** The meeting is created with `POST https://api.zoom.us/v2/users/{userId}/meetings`. The request carries an `Authorization: Bearer` header with an access token, and its JSON body contains this setting:

```json
"settings": {
  "auto_recording": "cloud"
}
```

- **Learning that it finished.** The integration subscribes to the `recording.completed` event, which is the territory of the `zoom-webhooks` skill.
- **Fetching the files.** Downloads go through `GET /meetings/{meetingId}/recordings` or `GET /users/{userId}/recordings`, covered by the `zoom-rest-api` skill.

## Is raw media capture the goal, with a recording wanted even if it fails?

In that case cloud recording is the last resort, started from inside the bot through the Meeting SDK's `IMeetingRecordingController`. The guide's `startRecordingWithFallback` function attempts raw recording first. Should that fail, it tries local recording, and only afterward cloud recording. With all three exhausted, it logs "All recording methods failed".

## Summary

| Question | Planned cloud recording | Fallback cloud recording |
|---|---|---|
| Where it is requested | REST API, at meeting creation | Meeting SDK, in the bot |
| Position | First choice | Third, after raw and local |
| Meeting SDK's role | Joining only | Joining and starting the recording |